**Telling apart HTTP 400 responses when archiving a Claude API environment**

An HTTP 400 from an archive request does not reveal its cause through the status alone, as two named errors share that status. Read `error.details.error_code` in the response body to distinguish them. The value may be `organization_on_hold` or `claude_code_key_creator_not_member`, the two codes listed for the beta Archive Environment endpoint (`POST /v1/environments/{environment_id}/archive`). Error handling should also cover the general HTTP errors, which every Claude API method can produce.